**Could someone paste a curl command that promotes a service account to workspace admin on the Claude API?**

This calls the Update Service Account Workspace Member endpoint:

```bash
curl https://api.anthropic.com/v1/organizations/workspaces/$WORKSPACE_ID/service_accounts/$SERVICE_ACCOUNT_ID \
    -H 'Content-Type: application/json' \
    -H 'anthropic-version: 2026-10-21' \
    -H "Authorization: Bearer $ANTHROPIC_API_KEY" \
    -d '{
          "workspace_role": "workspace_admin"
        }'
```

Set `WORKSPACE_ID` and `SERVICE_ACCOUNT_ID` to your own IDs. Don't let the name `ANTHROPIC_API_KEY` mislead you: the value passed as the Bearer token must be an OAuth access token with the `org:admin` scope, from `ant auth login --scope org:admin` or a workload identity federation rule. An Admin API key is not accepted. On success, `workspace_admin` replaces the service account's previous role in that workspace.